Hitting the output limit means two different things in a tabletop-game companion app. Sometimes Claude's story narration is clipped, which players can live with. Sometimes the update to a character sheet is clipped, and saving it would corrupt the sheet.

The beta tool runner in the TypeScript SDK reports `stop_reason` `max_tokens` in both cases, so look at the turn's content. With a `tool_use` block present, the tool input was cut off: throw an error and do not retry it. On a text-only answer, no handling is needed, because the loop ends and the runner returns the truncated text as its final message.

```typescript
class TruncatedToolInput extends Error {}

const message = await messageStream.finalMessage();
const hasToolUse = message.content.some((b) => b.type === "tool_use");
if (hasToolUse && message.stop_reason === "max_tokens") {
  throw new TruncatedToolInput(`tool input cut off by ${message.stop_reason}`);
}
```

Any retry `catch` around the runner should rethrow `TruncatedToolInput`. Schema validation is no substitute, since truncated input can still pass it.